A Claude Code session that opens on the default model, with a warning naming one model you requested and another that was substituted, was given a disallowed model through the `model` setting, `ANTHROPIC_MODEL`, or `--model`. Asking for a disallowed model with `/model` produces an error and no switch. Putting it in `ANTHROPIC_DEFAULT_MODEL` does nothing, since Claude Code disregards the variable. These three outcomes are how a main model selection is handled when it stays blocked by an administrator's `availableModels` allowlist.